Eight to twelve risks, five to ten competitors, and bios of 300-400 words apiece for three or four executives are the counts that company research has to meet before a final initiation report is assembled under the initiating-coverage skill. The research document as a whole should run 6-8K words. These figures make up the Task 1 portion of the input verification that runs ahead of Task 5, Report Assembly, in this equity research skill from the anthropics/financial-services repository.